**Every single customer in my Claude API user profile list has `"efs": null`. Surely at least one of them applied to Enterprise Frontier Safeguards?**

The list cannot tell you. A list of user profiles does not report this program, so `programs.efs` reads `null` there for every profile. Retrieve the individual beta user profile to read its standing in Enterprise Frontier Safeguards, one of the Anthropic programs tracked under `programs`.

On a retrieved profile, `efs` is `null` unless your platform's attestation for the program is in place on that profile, or the entity it represents has applied to the program. Send the request with no user-profiles beta header, because `user-profiles-2026-09-04` and earlier headers return `trust_grants` in place of `programs`.